validate-command.sh is an example script in the testing guide of the command-development skill, part of Anthropic's plugin-dev plugin. It takes a Claude Code slash command file as its argument and exits with status 1 if the file is not found, lacks a `.md` extension or is empty. The frontmatter check is conditional. It runs only when the first line starts with `---`, and it then requires exactly 2 markers in the first 50 lines.

```bash
if head -n 1 "$COMMAND_FILE" | grep -q "^---"; then
  MARKERS=$(head -n 50 "$COMMAND_FILE" | grep -c "^---")
  if [ "$MARKERS" -ne 2 ]; then
    echo "ERROR: Invalid YAML frontmatter (need exactly 2 '---' markers)"
    exit 1
  fi
fi
```